**Q: My Claude Agent SDK loop receives message objects, but I only want Claude's words and a sign that it's done. What do I check?**

Look for text blocks inside assistant messages, and watch for the result message that ends a response. In TypeScript, inside the `for await` loop over `query()`:

```typescript
if (message.type === "assistant") {
  for (const block of message.message.content) {
    if (block.type === "text") {
      console.log(block.text);
    }
  }
} else if (message.type === "result") {
  console.log(message.subtype);
}
```

Python uses classes imported from `claude_agent_sdk`, with `client` as an open `ClaudeSDKClient`:

```python
from claude_agent_sdk import AssistantMessage, ResultMessage, TextBlock

async for message in client.receive_response():
    if isinstance(message, AssistantMessage):
        for block in message.content:
            if isinstance(block, TextBlock):
                print(block.text)
    elif isinstance(message, ResultMessage):
        print(message.subtype)
```

The path to the blocks differs: `message.message.content` in TypeScript and `message.content` in Python. In both languages the result message carries a `subtype`, such as `success`.